A catering company's menu-planning agent depends on a vendor's relay that will never support replies delivered incrementally. The developer needs a checklist for making the server ask for whole replies instead.

On self-hosted Claude Managed Agents, where that relay is the model gateway, this means turning off streaming. It takes three steps, in order:

1. Raise the read timeouts of the model gateway and its proxies so that they match `limits.model_call_timeout`, which is 20 minutes by default.
2. If the server uses a provider other than `gateway`, remove the settings that `gateway` doesn't accept, such as `inference.model_fallback`. Leaving them in stops the server from starting. Then switch to the `gateway` provider.
3. Set `inference.gateway.streaming` to `false` and apply the change.

A server that already uses the `gateway` provider skips the second step, but the timeouts in the first step still need raising.